**Nine shortlisted model settings in the Claude Cookbooks latency notebook**

Nine model settings made the shortlist for the last run of the Claude Cookbooks latency optimization notebook. Opus 5.5 with fast mode appears at every effort, and so do Haiku 5.5 and Sonnet 5.5. Prefetch and bigger pages were switched on or off for each setting. The run supports the notebook's "Putting it all together" section, and its task attempts are saved in `race.jsonl`.